**How to Keep AI Projects From Fragmenting: The Cox Communications Method**

Cox Communications is a company of 15,000 colleagues, and Anthropic asked its Head of AI, Eric Pace, how it stops their ideas from turning into disconnected projects. The steps below restate the practices he described in that Q&A, published June 25, 2026.

1. **Send ideas through a funnel.** Pace said Cox gives employees latitude to build, but inside a construct the company provides. Within that construct, Cox can gate use cases, meaning it controls which ones go forward.

2. **Select for value and accept a small number.** Pace stated the standard directly: "I don't need a thousand flowers to bloom, I need 10 that produce value."

3. **Check for existing work first.** Cox brings people together and tells a team that, before it builds something, it should talk to the team that already built it. Both teams can then use the result.

4. **Get shared understanding before building.** Pace described this practice when asked about skeptical leaders. Colleagues who were told that machine-learning models would be extended asked what he was talking about. He responded by telling the same story over and over ("a thousand times," as he put it), having Claude help rewrite it, and having the conversation again. Once it clicked in the room and ideas started flowing, he treated that as the time to build something together.